A community radio station's show-notes generator still produces text, yet the performance monitor lists no Claude traffic at all. The logs hold no errors. The only recent change was upgrading the `anthropic` Python SDK to 1.x.

SDK 1.x sends its requests through `httpx2`, a maintained fork of `httpx`. Tools that observe or stub HTTP by patching `httpx` still import normally, but they silently stop seeing those requests. The affected tools include OpenTelemetry's `HTTPXClientInstrumentor`, Sentry's `httpx` integration, `respx`, `pytest-httpx` and `vcrpy`, so mocks in the tests can go blind the same way.

Calling `httpx2.alias_httpx()` restores them by making `import httpx` resolve to `httpx2`. It must run before those tools, `httpx` or `httpcore` are imported:

```python
# top of the application entry point
import httpx2

httpx2.alias_httpx()
```

Under pytest the call goes in an early plugin. It is for applications, never a library's import path.